**I've shipped Flutter apps for years, and my instinct with Zoom's Video SDK is to lock versions rather than trust whatever the docs show. Reasonable?**

Yes, that matches the recommendation in the Video SDK Flutter troubleshooting notes of the Zoom plugin, the partner-built Claude plugin in Anthropic's knowledge-work-plugins repository. The notes tell you to pin tested versions and to maintain an internal compatibility matrix, meaning your own record of which versions work together. They give two signs of drift between docs and packages. First, some Zoom docs mention package versions and setup patterns that may lag the current wrappers. Second, the API reference is very large and highly version-sensitive, with helpers, enums and errors named as the affected areas.